# Worked example: which Claude models can take a 350K-token codebase?

A developer wants to send Claude a repository of about 350K tokens and get back a refactoring plan of up to 50K tokens. Two limits decide which models qualify: the context window and the max output.

| Models | Context window | Max output | Fits? |
| :-- | :-- | :-- | :-- |
| Claude Fable 5.2, Opus 5.6, Sonnet 5.6, Haiku 5.5 | 1M tokens | 128K tokens | Yes |
| Claude Opus 4.5, Haiku 4.5 | 200K tokens | 64K tokens | Input too large |
| Claude Sonnet 4.5, Sonnet 4 | 200K tokens | 64K tokens | Input too large |
| Claude Opus 4.1, Opus 4 | 200K tokens | 32K tokens | Input and output too large |

The first row is the latest lineup, which developers should default to where possible even when an older model is still available.

Trimming the repository to 100K tokens would bring it inside a 200K window, but Claude Opus 4.1 and Claude Opus 4 still could not write 50K tokens. Availability is a further obstacle, because the four models in the last two rows are retired with narrow exceptions:

- Claude Opus 4.1 remains on Claude Models on Google Cloud (Google managed) and Bedrock.
- Claude Opus 4 and Claude Sonnet 4 remain on Claude Models on Google Cloud (Google managed).
- Claude Sonnet 4.5 remains on Amazon Bedrock (bedrock-runtime).

To run this check in software, call the Models API (the List Models endpoint, `models/list`). It returns `max_input_tokens`, `max_tokens` and a `capabilities` object for every available model, so the application can compare 350K with `max_input_tokens` and 50K with `max_tokens`.